**Q: Client reviews eat my week on both ends, digging up context beforehand and writing everything up afterward. How does Claude for Financial Advisors handle those two jobs?**

A: The Claude for Financial Advisors plugin has a separate skill for each end. Pre-meeting prep consolidates information from connected systems into a single brief for the advisor to review. That brief includes the client's holdings, recent account activity and open items from prior meetings, so the advisor isn't reconstructing context from three systems. Once the meeting is over, Post-meeting notes and follow-up takes a transcript and turns it into a client summary, a recap email and CRM tasks in one pass, instead of the advisor doing each by hand after the call.